**The `text` value of a prefilled response**

In a prefilled Claude Messages API request, the response's `text` value holds only the continuation. The prefill, which is the `assistant` message you placed last in `messages`, isn't repeated. On Claude Opus 4.5 (`claude-opus-4-5-20251101`) with `max_tokens` set to `1`, the prefill `The answer is (` on a multiple-choice question returns `C`. Your code rebuilds the full text by joining the two parts. Here `message` is the response object in Python:

```python
prefill = "The answer is ("
text = next(block.text for block in message.content if block.type == "text")
print(prefill + text)  # The answer is (C
```